**Q: We support Mac, Windows, and Linux users on Claude Desktop on third-party (3P). Where is the log I should read when it reports a configuration error?**

A configuration error means that the app read the configuration but can't use it. Check **Help → Troubleshooting** in the app, or open the application log for the platform:

- **macOS**: `~/Library/Logs/Claude-3p/main.log`
- **Windows**: `%LOCALAPPDATA%\Claude-3p\Logs\main.log`
- **Linux**: `~/.config/Claude-3p/logs/main.log`

The file is named `main.log` on all three platforms, and each path includes a `Claude-3p` folder. On Linux, the `logs` folder name is lowercase. Example causes to look for are a missing or invalid required key for the chosen provider and an unrecognized `inferenceProvider` value.